**Walkthrough: three things arrive during one flight search**

A travel agent on the Claude API runs on Claude Haiku 5.5, a model with preserved thinking, where edits to already-sent content invalidate later thinking. Claude calls a client-side flight search tool. Before the loop continues, the application holds three items.

**1. A very long search result.** The application trims it to the relevant flights now, while it is still unsent. Once it has gone out, shortening or re-encoding it would invalidate the thinking that follows it. A seat-map image would get the same treatment: downscale first, then send.

**2. The traveler typed "morning flights only."** These are the user's words, so they join the user message that returns the result, as a text block placed after the final `tool_result`, before that message is sent. A system message is the wrong carrier, because Claude Haiku 5.5 and Claude Sonnet 5.5 can treat a user's words in a system message after tool results as a prompt injection and ignore them.

One exception applies. Had this turn used programmatic tool calling, or called a server tool still lacking a result, the message could contain nothing but `tool_result` blocks, and the traveler's text would wait for the next user message.

**3. The company's fare cap changed.** This value comes from the operator, so it can travel in a system message appended after the user message:

```json
{
  "role": "system",
  "content": "The fare cap for this trip is now 600 USD."
}
```

That message stays in place from here on. If the agent ran on Claude Sonnet 5.5, frequency would matter: that model can dismiss the operator's own instructions and reminders as injections when they follow every tool result. That rules out sending it a turn-scoped reminder (`clear_at: "next_user_message"`) after each one.